**Q: Which cost controls does the Claude Code on Google Cloud webinar cover?**

The webinar "How to control costs and show ROI for Claude Code on Google Cloud" presents best practices for controlling AI costs, and it names two kinds of control among them. One is spend caps, set at three levels: by user, by team and by organization. The other is model access rules, which are enforced centrally. The webinar, a technical session available on demand on claude.com, configures the Claude apps gateway on Google Cloud to govern spend and access.